**Handing out IAM roles for Claude this week. What is reserved for the admin one?**

Claude Models on Google Cloud (Anthropic managed) has three predefined IAM roles, and `roles/claude.admin` is the only one that permits these API calls:

- Usage calls
- Cost calls
- Safety Cases API (beta) calls

An identity that holds only one of the other two predefined roles isn't allowed to make them.

The same role matters for one Claude Console task. Enabling HIPAA readiness requires opening the Claude Console with `roles/claude.admin`, and the organization must also have active negotiated pricing with Anthropic and no zero data retention (ZDR) arrangement. Keep that in mind when you grant the role, because HIPAA readiness covers the whole organization and can't be undone after it is enabled.